An infrastructure engineer has spent a decade tuning her editor and shell scripts. Colleagues keep recommending AI helpers, but she has no interest in one that makes her abandon that setup, and she asks which kind of developer took to which tool at companies offering a choice.

Anthropic's case study of Stripe answers this for Claude Code. Stripe enabled six different coding assistants, and among them Claude Code found its niche with developers who wanted a capable assistant that fit into their existing command-line workflows without requiring them to switch editors. This matches a pattern that Stripe's developer infrastructure team observed: infrastructure engineers prefer command-line tools, while product engineers want in-editor experiences. At Stripe, such a developer had nothing to set up, because Claude Code came pre-installed and pre-configured on laptops and development boxes.